A design studio owner, Hiro, is adding several AI agents to a client project and wonders whether they should all be generalists or each do something distinct.

Lesson 2 of Anthropic's "Building effective human-agent teams" (June 24, 2026) says every human and agent gets a defined role with the right tools for the job. Some things are common to the whole team: Anthropic describes human-agent teams as sharing one roster, one set of artifacts and one working space. Other things belong to the agents themselves, which have their own credentials, skills and tool access. Different agents hold different roles. In Anthropic's example, one agent owns the data analysis for a project, another holds and enforces the design standard, and a third runs research synthesis. Hiro could divide his project's agents along similar lines while keeping everyone on one roster.